The effort parameter, which adjusts how many tokens Claude spends per response, covers different models on Amazon Bedrock depending on the API. Seven models are listed with effort only for Managed Agents: Claude Fable 5.2, Claude Mythos 5.2, Claude Opus 5.6, Claude Opus 4.6, Claude Opus 4.5, Claude Sonnet 5.6 and Claude Sonnet 4.6. One model goes the other way: Claude Mythos 5 is listed only for the Messages API. These differences describe the Amazon Bedrock platform entry, not Amazon Bedrock (bedrock-runtime).